**Is the 150-second wait per tool call or overall?**

*Our Python SDK worker for self-hosted Claude Managed Agents has several `@beta_tool` functions that can be in flight together. When a session is stopped, does each one get its own 150 seconds?*

No, 150 seconds is the total. When a self-hosted Managed Agents session (beta) is stopped, a Python SDK worker is unable to cancel a synchronous custom tool, meaning one defined with `@beta_tool`. It waits instead, up to 150 seconds in total, for such calls to finish.

Any tool that is still unfinished after the wait is left running, and the worker posts an error result for its call. An error result after a stop therefore doesn't tell you that the function has ended, because it may still be executing.